**`content` and billing at `schema_enforcement_failed`**

`schema_enforcement_failed` responses from the Claude API may carry little usable output. This stop reason, returned by models later than Claude 5.5 when structured output doesn't match the supplied schema, can come with an empty `content` field. The JSON you asked for can be cut short, or it can be absent altogether. You're billed for the response in each of these cases.